A nurse practitioner sees a patient for one complaint, refills a medication for another condition, and notices several chronic illnesses in the chart. She wonders which of these go on the claim and in what order. The `icd10-cm-skill` from Anthropic's Claude for Healthcare plugin, citing the ICD-10-CM Official Guidelines for outpatient coding, says a claim reflects the encounter, not the patient's chart. Its order is:

1. The reason for the visit, as the first-listed diagnosis.
2. Conditions evaluated, managed or treated at this visit. A medication refill or "stable, continue current plan" counts as managed.
3. Chronic comorbidities, only if they were addressed or changed medical decision-making this visit.

Her complaint-driven diagnosis comes first and the refilled condition follows. The other chronic illnesses appear only if they met the third test.